**Q: The oncall-kit's weather routine fires on a frequent schedule. Isn't that just a status bot polling and posting all day?**

No. Anthropic's oncall-kit deliberately has no polling status service. The weather routine, an optional standing prompt that has Claude run the repo's weather skill, is described in `templates/routines.md` as a deterministic cadence guard in front of an event-gated compose step.

The schedule does fire often, but the guard decides whether a firing does anything. Most firings are a two-read early exit that posts nothing and costs a few hundred tokens. Even on a full cycle, the routine posts to the channel only when one of the skill's gates fires. The channel hears only about events, and the report page absorbs everything else.